**Archive and Delete for Managed Agents sessions**

Archive makes a Claude Managed Agents session read-only, and the change cannot be reversed. Delete goes further: it permanently removes the session along with its event history, its container (the isolated compute instance where the agent's tools execute), and its checkpoints. Neither operation can be undone. The `ant` CLI has a beta command for each:

```sh
ant beta:sessions archive --session-id "$SID"
ant beta:sessions delete --session-id "$SID"
```